The external key IAM actions on Claude Platform on AWS are `RegisterKey`, `GetKey`, `ListKeys`, `UpdateKey`, and `DisableKey`. They manage customer-managed encryption key (CMEK) registrations and are account-scoped. Specifying a workspace ARN as the resource for any of them has no effect. A policy statement covering these `aws-external-anthropic` actions should use `Resource: "*"`.